A "previous" button in a session browser built on Claude Managed Agents (beta) can't rely on the SDK's automatic iterator, since that iterator only advances through `next_page` cursors. The application has to take a cursor from the current `GET /v1/sessions` response and submit it itself in the `page` parameter of a new list request. Sessions is currently the only list that offers backward movement, and the cursor to use is the value of `prev_page`.